**Shape of `client_tool_results` and `server_tool_results`**

`client_tool_results` and `server_tool_results` sit under `web_fetch.url_sources` in the Anthropic Terraform provider's `anthropic_beta_agents` data source. The first covers custom tools' results, and the second covers `web_search` and `web_fetch` results, as sources of fetchable URLs. Each has the same four read-only attributes: `all`, `except`, `none` and `only`. In `client_tool_results`, only two of them hold anything nested:

```
client_tool_results.all
client_tool_results.except.tools
client_tool_results.none
client_tool_results.only.tools
```

`all` and `none` have no nested fields.